**Three download failures compared: `download_cli.py` in claude-agent-sdk-python**

`scripts/download_cli.py` in the anthropics/claude-agent-sdk-python repository responds differently to different failures. The repository's verify skill lists three that are worth provoking. Its test setup replaces `curl` with a stub, a fake executable controlled by two environment variables. `CURL_BODY` sets the content that the stub writes to the file passed with `-o`, and a default script is written when it is unset. `CURL_EXIT` sets the stub's exit code and defaults to 0.

| Failure | How the test provokes it | Expected result |
|---|---|---|
| Bad download content | An HTML error page in `CURL_BODY`, or an empty body | The body check refuses it with no retry |
| `curl` is missing | An emptied `PATH` | Fails fast in one attempt |
| Genuine transient failure | `CURL_EXIT=22` | Retried, across 3 attempts |

Only the transient case retries, and its waits are real sleeps: jitter of up to 5s, then 2s and 4s. A full three-attempt run takes about 10 seconds. The skill advises budgeting for that time instead of assuming the script has hung.

The evidence of each stub call lands in a log file whose path is held in `$MARKER`. The `curl` stub appends one line per invocation:

```bash
echo "[stub curl] argv: $*" >> "$MARKER"
```

A file is required because `run_command()` captures the output of the child process, and anything a stub prints to stderr is swallowed. The companion `bash` stub logs to the same file and does nothing beyond listing the arguments it received.